`content_block_stop` is the streaming event to wait for before acting on a tool call from Claude Opus 5.6 under structured outputs or strict tool use. A call that never gets this event is unfinished. The client discards it, which means neither running it nor sending it back to the API. A stream that contains such a call can end with an `error` event.